**Stored versus applied settings for one Claude Tag channel**

Two questions can be asked about a single Slack channel in Claude Tag: what does the channel store, and what applies in it? The first is the default view, where null marks a setting that is unset on the channel and comes from inheritance. The second view folds in the settings levels above the channel and is requested with `include_inherited=true`; it returns 503 rather than resolve against a level that could not be read. Both views come from the beta Claude Tag API's Get Slack Channel operation:

```
GET /v1/organizations/claude_tag/slack_channels/{id}
```